**`Read` output of type `"text"` (Python Agent SDK)**

`"text"` is one output type of the `Read` tool in the Claude Agent SDK for Python. Its `file` object has `filePath`, `content`, `numLines` (lines returned), `startLine` (where the content starts) and `totalLines` (lines in the whole file). `truncatedByTokenCap` is present and True when a whole-file read exceeded the token cap, and `content` is then just the first page.

```python
{
    "type": "text",
    "file": {
        "filePath": str,
        "content": str,
        "numLines": int,
        "startLine": int,
        "totalLines": int,
        "truncatedByTokenCap": bool | None,
    },
}
```